**`agent_id` on `can_use_tool` requests (Claude Agent SDK for TypeScript)**

`agent_id` is a field on `can_use_tool` control requests, added in version 0.3.186 of the Claude Agent SDK for TypeScript. It arrived with a behavior change for background agents: they began forwarding permission prompts to the `canUseTool` callback instead of denying them automatically. The release also kept stdin open while background tasks are running.